Three scope variants appear for most Zoom webinar API endpoints in the Zoom plugin's granular OAuth scopes reference, found in the anthropics/knowledge-work-plugins repository. One is unsuffixed, one adds `:admin` and one adds `:master`, as with `webinar:read:webinar`, `webinar:read:webinar:admin` and `webinar:read:webinar:master`. A few endpoints list fewer. Each string begins with `webinar`, continues with one of four actions (`read`, `write`, `update`, `delete`) and then names the resource, giving the general pattern `webinar:<action>:<resource>`.